An invite in the Admin API is one of two routes into a Claude Enterprise organization; the other is the organization's single sign-on, where it is configured. Creating an invite emails an invitation to the recipient. Its status starts as `pending`. It becomes `accepted` once the recipient accepts, or `expired` once the `expires_at` time passes. The server, not the caller, assigns `expires_at`.